**Q: A colleague told me the raw audio from the Zoom Meeting SDK on Linux is 16-bit PCM at 32 kHz. Did they remember that right?**

They did. The Meeting SDK Linux reference in the partner-built Zoom plugin for Claude (anthropics/knowledge-work-plugins repository) describes the raw audio this way:

- **Format**: raw PCM
- **Sample rate**: 32000 Hz
- **Bit depth**: 16-bit
- **Channels**: mono or stereo

The one thing your colleague left out is the channel count. The reference lists both mono and stereo, so the format is not limited to a single channel layout. The sample rate and bit depth each have one listed value, 32000 Hz and 16-bit.